Importing a telemetry destination into Terraform doesn't strip the API key or other request headers it sends to your observability platform. An imported `anthropic_beta_telemetry_destination`, a resource of the Anthropic Terraform provider, retains them. They just won't appear in the generated configuration, since header values never come back from the API. If you want Terraform to manage them, two arguments must be set in the same apply: `headers_wo` and a new `headers_wo_version`.